**Q: How much throughput do we start with on Claude in Amazon Bedrock, and who do I talk to if launch traffic outgrows it?**

The default quota for Claude in Amazon Bedrock (`bedrock-mantle`) is 2 million input tokens per minute (TPM). You can request as much as 5 million input TPM and 500,000 output TPM, and requests within those figures need no additional Anthropic approval.

Request counts are limited separately from tokens. AWS enforces requests-per-minute (RPM) limits on the Bedrock side, so if RPM is what holds you back, contact AWS Support for an adjustment.